**Checks applied to `state_changes` entries**

`state_changes` lists events such as opened tabs and downloads inside a `browser_state` block of the Claude API's browser use tool. Four problems cause `invalid_request_error`: an empty array, a `tab_opened` entry whose `tab_id` is absent from `tabs`, two entries sharing one `download_id`, and a field that the entry's `type` doesn't declare. With nothing to report, omit the field or the whole block; an empty value is never the way to say it. This fragment is rejected:

```json
{
  "type": "browser_state",
  "tabs": [{ "tab_id": "tab-1", "title": "Documentation", "url": "https://example.com/docs", "active": true }],
  "state_changes": []
}
```